# Auto mode in Claude Code 2.1.236

In Claude Code's auto mode, a classifier reviews the commands that Claude wants to run. Version 2.1.236, released on August 19, 2026, made three improvements to that review, each addressing a different way it could be uneven.

The first concerned allow rules, the permission rules that approve an action in advance. The release set aside allow rules for `Monitor` for as long as auto mode is active. As a result, a Monitor command is reviewed in the same way as a Bash command, even when a matching allow rule exists. The change was described only for periods when auto mode is on.

The second concerned where Claude Code runs. On Bedrock, Vertex AI and Foundry, and in any setup where telemetry is disabled, the classifier was moved onto the defaults it uses on the Claude API. Severity-scored classification is among those defaults. A team with some developers on Vertex AI and others on the Claude API therefore has one set of classifier defaults from this version onward.

The third concerned the state of the repository. Auto mode performs a git status check, and a repository could previously mislead it through this setting:

```
status.showUntrackedFiles=no
```

With that value in place, the check could report a clean tree even though untracked files were present. Version 2.1.236 closed the gap, so the setting can no longer trick the check into reporting the tree as clean.